**Server-side credentials for connected company tools**

Credentials are kept server-side when a company connects its existing tools to one enterprise app-building platform on the Claude Marketplace, according to that platform's listing. The connectable systems include a database, a data warehouse, chat, a customer relationship management (CRM) system and other tools. The stated purpose is to "Use the systems you already have", and the platform making this offer is Major, which is powered by Claude.